**I keep a spreadsheet of per-token prices for working out what my agents cost. Do I have to add the advisor model to it?**

For advisor consultations in Claude Managed Agents (a beta under the `managed-agents-2026-04-01` header), you can skip the spreadsheet. An advisor is the stronger model that a working agent consults mid-turn, and each consultation has its own thread. That thread's `usage` object gives you the token counts, `input_tokens` and `output_tokens`, plus `usage.list_cost`.

The `list_cost` value is the thread's tokens already priced at the advisor model's public list price. The API hands you the figure, so there is no rate card for you to maintain. It reflects the advisor model's price, not the price of the working model that asked for advice.